Organization-wide Terraform resources have a specific role requirement on Claude Models on Google Cloud (Anthropic managed). The Anthropic Terraform provider (with `platform = "google_cloud"`) signs in through Application Default Credentials, whose account needs an IAM role on the project in any case. To manage something like `anthropic_workspace` or `anthropic_external_key`, which affects the entire organization, the role required is `roles/claude.admin`.